Checking tool inputs by hand is discouraged in a Python MCP server. Each input should instead be described by a Pydantic model whose constraints do the validating, so a bound like `ge=0` is declared on the field. Function signatures should always carry type hints for both parameters and return values, as in `async def example_search_users(params: UserSearchInput) -> str`. These three practices appear in the Python guide of Anthropic's mcp-builder skill as "Use Type Hints", "Pydantic Models" and "Avoid Manual Validation".

```python
offset: Optional[int] = Field(default=0, description="Number of results to skip for pagination", ge=0)
```